Nobody has to know Claude's artifact types before asking for one. A person may name the kind they want, and they may also explain the work and leave the choice to Claude. Common work, including documents, presentations and designs, has its own named kinds of artifacts. An intake form or an interactive tool may match none of those, and in that case the right request is for a custom artifact, a page Claude builds from scratch.